Anthropic's Gradial case study, which covers the startup's marketing execution with Claude Opus 4.7, reports a result for bulk component update operations. Such operations used to take 300+ hours. The study says that with Gradial and Claude they can be done in less than 10 hours, with perfect accuracy. Gradial is an AI-native platform whose agents execute content work for enterprise marketing teams.